**Making Claude for Intune selectable in Conditional Access**

For Claude for Intune (the managed version of Claude for iOS) to be chosen in a Conditional Access policy, it must be registered in the Microsoft Entra tenant. To work with Microsoft Intune app protection, it needs a permission approved. One action covers both, no organization can skip it, and it must happen before employees sign in. An employee tapping "Continue with Microsoft" cannot supply it, since only an Entra admin can. That action is granting admin consent.